A team lead commits three off switches to the repository: no auto mode during planning, no skills synced from claude.ai, no plugins synced from claude.ai. Nobody's Claude Code sessions change.

The values are in the wrong file. For these keys, a `false` in the shared `.claude/settings.json` is ignored:

```json
{
  "useAutoModeDuringPlan": false,
  "syncClaudeAiSkills": false,
  "syncClaudeAiPlugins": false
}
```

Claude Code honors the same `false` from any managed source (settings the organization deploys), from `--settings`, from `~/.claude/settings.json`, or from `.claude/settings.local.json`. It holds even when the winning managed source sets `true`. Each teammate can therefore set it personally, or an administrator can deliver it through a managed source.

One caveat applies to `useAutoModeDuringPlan`: in some cases a user or local `false` doesn't apply.